Lena's scheduling app shows up on the Artifacts page in Claude, yet clicking it sometimes fails to open anything. Her server follows an in-house convention of joining a prefix and an action with a double underscore, so the tool is called `clinic__open_schedule`.

The tool is marked as a global entry point, the mark that lets Claude list a remote connector's MCP App for direct launch. The `name` of a marked tool should avoid three patterns: two underscores in a row, two dots in a row, and a dot next to an underscore. With any of them, Claude still lists the app, but opening it from the entry point can fail.

Renaming the tool to `open_schedule` removes the pattern. She then refreshes the connector's tools list to see the change on her own account immediately.